**Q: Weird one: sessions on our Claude Code self-hosted runners work fine, then about half an hour in, every call fails. We launch them through a wrapper script. Related?**

Very likely. The runner rotates the session's short-lived `CLAUDE_CODE_OAUTH_TOKEN` over the session's stdin. If your wrapper script severs stdin, rotations can't reach the session, and failures about 30 minutes in are the symptom.

To check, search the runner's log (here `runner.log`) for `WARNING:` lines containing either phrase:

```bash
grep 'WARNING:' runner.log | grep -E 'NOT delivered|reports that its stdin has closed'
```

This check requires Claude Code v2.1.352 or later on the runner and in the session. The wrapper needs to keep stdin and file descriptor 3 attached. Self-hosted environments are in public beta on Team and Enterprise plans.